**Claude Fable 5.2 pricing**

Claude Fable 5.2 (`claude-fable-5-2`) is priced at $8 USD per million input tokens and $40 USD per million output tokens. Tokens read from the prompt cache cost $0.20 USD per million on this model. All three figures are lower than those of Claude Fable 5, which charges $10 USD for input, $50 USD for output and $1 USD for cache reads, each per million tokens.